**Q: New to the Anthropic TypeScript SDK here. We want to administer Claude Tag from code. What's available, and under what name?**

Claude Tag administration is in the beta namespace, at `client.beta.organization.claudeTag`. It contains three resources, each mapped to a path under `/v1/organizations/claude_tag/`:

- `slackChannels` covers Slack channels, at `/v1/organizations/claude_tag/slack_channels`.
- `slackWorkspaces` covers Slack workspaces, at `/v1/organizations/claude_tag/slack_workspaces`.
- `bundles` covers Claude Tag bundles, at `/v1/organizations/claude_tag/bundles`.

Each of the three has a `list` method that takes only a params object, written here as `params`:

```ts
const bundles = await client.beta.organization.claudeTag.bundles.list({ ...params });
```

The method sets differ: `slackChannels` has both `create` and `delete`, `bundles` has `create` but no `delete`, and `slackWorkspaces` has neither.